**Skipping interim output without losing it**

An async tool loop on the Claude Messages API sometimes skips a progress update, the interim output of a tool call that is still running. In that case the loop retains the output and makes no request. The sample Python loop has a trap here. During a hold, when the application leaves Claude's `wait` call unanswered, the response that contains the call hasn't been stored. `last_results`, which tracks the results in the last message, therefore still shows those that preceded the response. Make the choice to skip only once `add_response` has run.